**We skipped a generation and are still on Claude Haiku 3.5 with code execution and the text editor tool. Is jumping straight to Claude Haiku 5.5 only a model ID swap?**

It takes more than that. Code on Claude Haiku 3.5 or Claude Haiku 3 needs every change that Claude Haiku 4.5 code needs, such as removing `temperature`, `top_p` and `top_k` and replacing assistant prefill. Extra steps come on top, including two tool upgrades:

- **Code execution:** if you use `code_execution_20250522`, move to `code_execution_20250825` or a later version.
- **Text editor:** move to `text_editor_20250728`.

You also replace the old model ID with your platform's Claude Haiku 5.5 ID, which is `claude-haiku-5-5` on the Claude API.